**Q: Am I right that QuickDesign's Advantage+ command makes 16 ad variations at once and can drop them all in a folder?**

Yes. In the QuickDesign CLI, the Smart Ad Creator command for this is:

```text
ad-creator advantage-plus --product-url [--brand-kit] [--wait] [-o dir]
```

It fans out 16 ad concepts from one product URL, whereas `ad-creator generate` handles a single concept. When you pass `-o <dir>`, every completed concept is saved to `<dir>/<concept>.jpg`, so each image file in the directory is named after its concept. The `--brand-kit`, `--wait` and `-o` flags are all optional.